When the words for a requirement are missing, or explaining it would take too long, existing code can stand in for the description. An example prompt to Claude Fable 5: "This Rust crate in vendor/rate-limiter implements the exact backoff behavior I want. Read it and reimplement the same semantics in our TypeScript API client." The languages may differ, and the author says code conveys markup and structure far more richly than a screenshot, ranking it above diagrams, documentation and pictures. This is the "references" pattern in "A field guide to Claude Fable 5" (July 6, 2026).